**Can a structured outputs schema contain a list of objects?**

*I've been assuming that Claude's schema-constrained output has to be flat, so I planned a second request for invoice line items. Am I overcomplicating this? I'm on the Python SDK.*

One request is enough. Structured outputs make Claude's response follow the schema you send, and a Pydantic model passed as `output_format` to `client.messages.parse` can contain other models. This `Invoice` holds a list of `LineItem` objects next to its simple fields:

```python
from pydantic import BaseModel


class LineItem(BaseModel):
    description: str
    quantity: float
    unit_price: float


class Invoice(BaseModel):
    invoice_number: str
    date: str
    total_amount: float
    line_items: list[LineItem]
    customer_name: str
```

Pass `output_format=Invoice` with a supported model such as `claude-opus-5-6`. The line items are extracted in the same call as the invoice number, date, total and customer name.